**`desktop_ssh_policy_check_failed` event in Claude Desktop**

`desktop_ssh_policy_check_failed` is the OpenTelemetry event for a failed policy check, the test in which Claude Desktop 3.6556.1 or later asks Claude Code which permission rules apply on the host. Its attributes include:

* `reason`: `rules` when Claude Code lists none of the sent deny and ask rules as managed policy, or `claude_code` when Claude Code itself reports that it left out the organization's policy
* `backend_kind`: `ssh`, or `wsl` for a Code session in WSL

Claude Desktop sends no event when the check passes again.